A music teacher installs a new local sheet-music server for her older scheduling assistant, and it refuses to start with a JSON-RPC error. The server's author, reading her report, sees that the very first message was `initialize`.

Her assistant is a legacy Model Context Protocol (MCP) client (revision `2025-11-25` or earlier, which opens with that handshake). His server is modern-only (revision `2026-07-28` and later, using per-request `_meta`). This pairing fails, and legacy clients have no fall-forward mechanism. On stdio the server rejects `initialize` with a JSON-RPC error whose exact code is implementation-defined, since `initialize` is an unknown method and the request also lacks the required `_meta` fields. The server SHOULD name its supported versions in that error, which may be the only diagnostic she sees. To serve her, the author can make the server dual-era, supporting both styles.